A paralegal has a long brief due for review and is tempted to spot-check a dozen citations and call it done.

The brief-section-drafter skill in Anthropic's claude-for-legal GitHub repository rules that out. A cite-check, meaning a review of each citation against its source, must be exhaustive, not selective, whether Claude, another skill or a human reviewer runs it. It works in two passes.

The first pass extracts. The checker reads the whole document and lists every citation: cases, statutes, regulations, record cites and secondary authority. It then reports the count in this form:

```
Found [N] citations.
```

The second pass checks each listed citation against its source. The skill's instructions for this pass are short: "Don't sample. Don't stop when you get tired." Building the list first gives the paralegal a known total that the second pass has to cover.